**nvflare-convert-pytorch**

`nvflare-convert-pytorch` belongs to the NVIDIA FLARE plugin in the Claude marketplace. The skill converts existing plain or manual PyTorch training code into an NVFLARE (NVIDIA FLARE) federated job. To do so it uses Client API model exchange, local validation, and job export. One trigger given in its description is a user naming plain PyTorch.